**`ResultError` and `claude-agent-sdk` 0.2.140**

`ResultError` is a typed error that the `claude-agent-sdk` Python package added in release 0.2.140. The Claude Cookbook scheduled repository reviewer catches it on its failure path with `except ResultError`, which is why the recipe sets 0.2.140 as its minimum SDK version. The other required tools are Python 3.11 or later and an Anthropic API key.

```bash
pip install -U "claude-agent-sdk>=0.2.140" python-dotenv
```